Running its own clusters is routine for a regional grocery chain's IT group, and its lead wants the agent that drafts weekly stocking plans to run there too. She asks a teammate how the company gets started with hosting Anthropic's agents on its own infrastructure.

What she is after is self-hosted Claude Managed Agents, and access to it has to be requested. The way to ask is to contact the company's Anthropic account team. There is a second path for people whose company has already been through that step: anyone who belongs to a Claude Console organization that already has access can sign in to the Claude Console at platform.claude.com and switch to that organization. Her teammate first checks whether an existing organization has access, and otherwise writes to the account team.